Dr. Okafor manages a university materials lab and has three questions from students: whether Claude may approve its own steps during research work, whether it is available in the learning area, and whether it works on a wrist.

The lab's administrator can answer from one Compliance API call, `GET /v1/compliance/organizations/{organization_id}/settings`, which returns the settings in force. The boolean `claude_science_auto_mode_enabled` reports whether members can use auto mode in the standalone Claude Science desktop app. In auto mode, Claude approves its own actions. `claude_academy_inference_enabled` ("Claude in Academy") reports whether members can use Claude in Claude Academy. `claude_for_apple_watch_enabled` ("Claude for Apple Watch") reports whether members can use Claude for Apple Watch. A name may be missing from the list when administrators cannot change that setting, for example because it is not available to the organization.